A developer who edits a profile's OAuth permissions in the `ant` CLI (the shell client for the Claude API) and sees no change has skipped a step: logging in again. Scopes are asked for during login and then stay stored on the profile, so rewriting the stored value alone does not apply it. The config key involved is `scope`, editable through `ant profile set`, and the matching login flag is `--scope`. Running `ant auth login` once more is what puts the edit into force.